The BlackRock Advisor Center plugin in the Claude marketplace contains seven skills. Its listing names them as `ac360-capability-router`, `guided-benchmark-selection`, `guided-portfolio-builder`, `portfolio-observations-and-opportunities`, `portfolio-review`, `tax-and-capital-gains-analysis` and `wealth-projections`. Each skill handles one kind of Advisor Center task, from routing requests and choosing benchmarks to building portfolios, reviewing them, analysing capital gains distributions and explaining projected wealth.